# Decision guide: what to do after a `/context` warning in Claude Code

Two commands free context space in a Claude Code session. `/compact` summarizes earlier turns, and `/clear` starts over. Whether you need either depends on which warning `/context` printed and on whether auto-compact, the feature that compacts a conversation automatically, is on.

**Does the warning begin with `Context exceeds`?** The conversation is larger than the model's context window. Check auto-compact next.

* *Auto-compact is on.* This is the default, and no command is needed. Type your next message and send it. Only if it fails with `Prompt is too long` do you have more to do, and the recovery steps for that error then apply.
* *Auto-compact is off.* You have to act in the session. Run `/compact` if the warning names it, or run `/clear` to begin again. Every message fails until you run one of them: an interactive session reports `Context limit reached`, and `-p` output reports `Prompt is too long`.

**Does the warning mention a `compaction window`?** An example is `Context is 94k tokens past the 200k-token compaction window — run /compact to reduce usage.` Choose by what you want to keep.

* In a multi-turn conversation that you want to continue, run `/compact` to summarize the earlier turns and free space.
* When a fresh start suits you better, run `/clear`.

| Warning | Auto-compact | Action |
| :- | :- | :- |
| `Context exceeds` | On | Send the next message |
| `Context exceeds` | Off | `/compact` if named, or `/clear` |
| Compaction window | Either | `/compact` in a multi-turn conversation, or `/clear` |